**Decision Guide: Which Claude Coding Offering Fits the Job?**

Anthropic's coding solutions page (claude.com/solutions/coding) describes several ways for developers to work with Claude. This guide sorts them by task, using Anthropic's own descriptions.

**The task is changing code from the terminal.** Claude Code, Anthropic's agentic coding product, runs there. Anthropic says it brings the Fable 5.1 model to the terminal with deep codebase awareness, and that it edits files and runs commands directly in the developer's environment.

**The task is finding and fixing a bug.** Writing, testing and debugging complex software is the first use that Anthropic lists under the heading "Scale coding impact, not overhead." An illustrative demo on the page shows such a session. Claude examines auth-related files, runs the login flow and detects "401 Unauthorized: Token expired." It traces the error to a token refresh mechanism that mishandles expired tokens, a refresh token absent from the request header, and improper handling of 401 responses. Claude then updates the refresh logic and the request interceptor and tests the fix.

**The task is understanding a codebase.** For this, Anthropic points to GitHub integration, through which it says Claude analyzes codebases with expert-level reasoning.

**The task is handing work off or deciding as a team.** Under the same heading, Anthropic offers delegation of development tasks through computer use, and a shared workspace to fast-track smarter engineering decisions.

**The task is putting Claude inside an app.** Anthropic's API lets developers customize how Claude fits into their solution, and the Workbench serves for improving and evaluating prompts.